An antibody engineer is tired of making candidate after candidate at the bench and hoping one works. Sarah Kummerfeld, Chief Scientific Officer of the Garvan Institute, said in Anthropic's Q&A on the institute's use of Claude that "rational drug design is actually becoming a reality." She described two steps handled by two kinds of tool. Large language models can help identify a target for a new drug. Protein structure prediction tools, which she said can now predict structure with machine learning and no experiment, then allow researchers to design new antibodies. The result, according to Kummerfeld, is a different starting point in the lab: where scientists had to do a lot of trial and error, they can now come in with a very specific hypothesis.